`{"type": "mcp_toolset", "mcp_server_name": "example-mcp"}` is a complete MCPToolset for Claude's MCP connector, the beta Messages API feature for remote Model Context Protocol (MCP) servers. Since it has no `default_config` and no `configs`, all tools of the server named `example-mcp` are enabled. It goes in the request's `tools` array:

```json
"tools": [
  {"type": "mcp_toolset", "mcp_server_name": "example-mcp"}
]
```

When migrating from the deprecated `mcp-client-2025-04-04` version, use this form for a server definition that lacked `tool_configuration`.